For the "quick question" channel, where employment questions need jurisdiction-aware answers, Claude for Legal offers `/employment-legal:wage-hour-qa`, the agent named Wage & Hour Q&A. For a move into a new country, where the team must start weighing an employer of record (EOR) against an entity and brief outside counsel, it offers `/employment-legal:expansion-kickoff`, the International Expansion Planner. Both belong to the `employment-legal` plugin in Anthropic's `anthropics/claude-for-legal` repository, and neither is a substitute for a lawyer.